Seeing `program_error` in `result.error.type` on a `workflow_run.status_ended` event means that the workflow failed. In Claude Managed Agents (beta), a dynamic workflow run gets this value in three cases: the workflow's code failed, the workflow let a failure on one of its threads (or in creating a thread) end the run, or the workflow broke a rule for workflows that is not a limit. The second case can start with a failed dependency, such as the model or an MCP server. The value alone therefore doesn't show whether the workflow's own code or a dependency was at fault.